A pulmonologist has chosen the statistical test for her main outcome and assumes her work on that part of the plan is finished. Her mentor asks what the final results table will show, how she will know the test was valid, and which patients it will cover. All three questions come from Section 9.4.2 (Analysis of the Primary Efficacy Endpoint(s)) of the clinical trial protocol template in Anthropic's clinical-trial-protocol skill, repository anthropics/healthcare.

For each primary endpoint, the template asks how results will be presented, for example as adjusted means (least-squares means, LSMEANS) with standard errors, odds ratios with 95% confidence intervals, prevalence rates or number-needed-to-treat. It asks for details on checking the assumptions that certain analyses require, such as proportional hazards, transformations or, when appropriate, nonparametric tests. Finally, it asks which populations from Section 9.3, Populations for Analyses, will be analyzed.